**Trim reasoning from an end, never from the center**

To send less of Claude's earlier reasoning, cut from the start of the sequence, cut from the end, or send none. Picking individual blocks in between fails on models with preserved thinking, and so does a filter that catches only a few blank-looking ones: the blocks after the missing one turn invalid, since every thinking block notes its predecessor. Claude no longer has the omitted reasoning, and later Claude API requests must not bring an omitted thinking block back.